**Our organization's Analytics API key gets refused in Claude for Government, yet it's still in the key list. Why?**

A key can be listed and refused at the same time when the **Analytics API** setting is off. That setting, on the admin portal's **Config** page, controls whether the Analytics API is available to an organization's keys, and off is its default. In that state the keys' requests are refused, and existing keys remain listed so you can revoke them.

Watch for a side effect when editing it. Saving **Analytics API** as off for an organization can also exclude that organization from tenant usage keys, which are keys tenant administrators create to read usage and estimated cost across organizations.